A product manager hears at a meetup that careful wording no longer matters, because what counts now is the documents and history you feed a model. He is deciding whether to keep a training session on writing good requests.

Anthropic's guide "Best practices for prompt engineering for 2026," dated November 10, 2025, gives him grounds to keep it. It defines prompt engineering as structuring instructions to get better outputs from AI models, and calls it "a fundamental building block within context engineering," the work of managing the larger context a model receives. The shift toward context engineering, the guide says, doesn't diminish prompt engineering's importance.

Its reasoning is that every well-crafted prompt becomes part of the larger context that shapes AI behavior, working alongside conversation history, attached files and system instructions. His session can teach prompt writing as one input among those four.